**I've saved my weekly report as a skill in Claude. What's actually missing for it to be an agent?**

Have Claude show you before you convert anything. A skill is saved work that you trigger, while an agent works toward a goal on its own. The Claude Academy course AI Fluency for Scientists (beta) suggests asking, in the chat where you made the skill:

```
I want to turn this skill into an agent. First I want to understand the difference. Make me a visualization that compares the anatomy of this skill with the anatomy of an agent that has the same objective, so I can see what additional pieces would turn this into an agent.
```

Look for the pieces the agent has that your skill lacks.